A developer advocate inherits a teammate's Claude Code plugin and opens a command that mentions a skill in passing. Nothing in the file says what that skill contributes, and she wants her rewrite to make it clear.

The skill-integration example, `commands/document-api.md`, in the plugin-dev plugin's command-development skill (anthropics/claude-plugins-official) handles this by describing the skill inside the command. After naming the api-documentation-standards skill, it adds:

```markdown
The skill provides:
- Standard documentation templates
- API documentation best practices
- Common patterns for this codebase
- Quality validation criteria

Generate production-ready API documentation.
```

Four key features are listed for this example: it invokes the plugin skill by name, documents the skill's purpose, sets clear expectations, and leverages the skill's knowledge. Her rewrite can follow the same order by naming the skill, stating requirements, listing what the skill provides, and ending with the request.